No beta header has to be added when an application sends an operator instruction after the conversation history in the Claude API. On a supported model and platform, appending `{"role": "system", "content": "..."}` to `messages[]` is enough. Code that calls Claude Sonnet 5 takes a different route, because that model lacks the feature and receives operator instructions through top-level `system`. The appended entry is called a mid-conversation system message, and Claude Fable 5.2 and Claude Opus 5 are examples of models that accept it.